**Questions and answers: Skills and running code on Claude Platform**

*What does an Agent Skill look like on disk?*
An Agent Skill is organized as a folder structure, and it uses a file format named `SKILL.md`. Authoring a skill means getting both right: the layout of the folder and the format of that file. Skills also have a defined loading behavior that an author should understand.

*Where is the API for skills?*
The Skills API is served at `/v1/skills`.

*My integration mentions `skills-2025-10-02`. Does that matter?*
It does. Migration steps exist for moving from `skills-2025-10-02`, and an integration that still carries this identifier should be taken through them.

*Can Claude's code work with a file that I provide?*
The Code Execution tool supports file upload. It supports container reuse too. Besides those two capabilities, an integration with this tool has to cover the tool's setup and the handling of its responses.

*How is Programmatic Tool Calling different from that?*
Programmatic Tool Calling, abbreviated PTC, runs a script and invokes tools from code. The defining trait is where the tool call originates: in the script. PTC has its own setup and its own script execution model, and whether it pays off is a question to ask for each workload.

*Which of these fits which need?*
A developer who is writing a skill works with the folder and `SKILL.md`. One who works with skills over the Claude API uses `/v1/skills`. Running code on uploaded files, or using a container again, points to the Code Execution tool. Invoking tools from within a script points to PTC.